A systems administrator at a manufacturing plant bought Office outright instead of subscribing. Some PCs run Office LTSC 2021 and newer ones run a volume-licensed Outlook 2024. A plant manager wants Claude in his inbox, and the administrator must say whether these installs are safe to plan around.

They are untested. Anthropic has not tested Claude for Outlook with Outlook 2021 or 2024 perpetual or volume-licensed editions, including Office LTSC. That differs from the 2016 and 2019 perpetual or volume-licensed editions, which are stated as not supported. The 2021 machines have a further issue: Microsoft ended support for Office 2021 and Office LTSC 2021 on October 13, 2026.

The supported clients are Outlook on the web, and Outlook on Windows or Mac with a Microsoft 365 subscription (macOS 13.3 or later on Mac). Exchange Online through Microsoft 365 is required.